Three client calls sit on Daniel's calendar for tomorrow. He is an account manager at a design agency, he still owes replies from last week's calls, and the background he needs for each client is scattered across the apps he works in every day.

One plugin in the Claude marketplace is described for this kind of work. The listing says: "Prep for client meetings, handle follow-up, and pull briefs together from the tools you already use." Those three jobs line up with Daniel's evening: getting ready for the meetings, dealing with what comes after them, and assembling a brief from his existing tools. To look it up, he goes to the Plugins page at claude.com/marketplace/plugins, which lists 2453 plugins and presents them as a way to bring the tools you already use into every Claude conversation.